"Author", as the SIL Open Font License 1.1 defines it, refers to "any designer, engineer, programmer, technical writer or other person who contributed to the Font Software." Font Software here means the files released under the license and clearly marked as such. The definition appears in the copy of the license that Anthropic's anthropics/skills GitHub repository carries in its THIRD_PARTY_NOTICES.md file.